Andy Fang's first advice to engineering leaders, given on Office Hours with Boris Cherny, was to use AI themselves. The DoorDash co-founder and CTO said this lets leaders encourage their teams and builds empathy for the anxiety or stress engineers may feel in changing how they work. He called it a kind of identity crisis for engineers tied to the craft of their code. Playing with the tools, he said, is the best way to understand how powerful they are and how drastically a workflow needs to change.